About ten subtasks is rarely exceeded for a focused review of a module of a few hundred lines, according to the sizing advice in Anthropic's orchestration mode example (Claude API, Python SDK, `claude-opus-5-6`). A broad audit of a large codebase can justify more, because the count should scale to what the user requested. Each subtask should cover a distinct concern, component or question instead of a single line or a slice of a file. This advice is the granularity guidance in the description of `Workflow`, the custom tool that runs those subtasks as parallel agents.